A submitted form, a new account or a modified record on a third-party site can all result from a Claude Managed Agents (beta) session, and these actions are taken on the developer's behalf, including ones that break a site's terms of service. Read-only intent offers no guarantee, since merely fetching a URL alters data on some sites. This write access comes from combining `unrestricted` networking in a cloud environment with the `bash` tool, which is able to send requests of any kind.